**One `send()` function for every request**

`send()` is the helper through which all requests pass in Anthropic's Python tutorial on thinking with tools for the Claude API. Each call uses an identical system prompt, tool list and thinking setting, while `messages` keeps growing. `get_record` is the lookup tool. The block-printing code is omitted here.

```python
SYSTEM = (
    "After each tool result, reflect on what it shows and "
    "plan your next step before you act."
)

def send() -> Message:
    response = client.messages.create(
        model="claude-opus-5-6",
        max_tokens=16000,
        thinking={"type": "adaptive", "display": "summarized"},
        system=SYSTEM,
        tools=[get_record],
        messages=messages,
    )
    return response
```

The prompt asks Claude to reflect and plan before acting.